Someone reading an escalation can learn when the customer last heard from support, what they expect and by what date, and whether they might escalate further. The same reader can see who and how many customers are affected, what they can't do, any revenue at risk where that applies, and how long the issue has been in the queue. These details fill the Customer Communication and Impact headings of the brief template in the customer-escalation skill of Anthropic's customer-support plugin.